To point the Anthropic Terraform provider at a particular cloud offering, set one string in the provider block. Claude Platform on AWS is selected with `aws`, Claude Models on Google Cloud (Anthropic managed) with `google_cloud`, and Amazon Bedrock with `bedrock`. When nothing is set, the value is `anthropic`. The argument that holds this choice is `platform`.

```terraform
provider "anthropic" {
  platform       = "aws"
  aws_region     = "us-east-1"
  aws_account_id = "123456789012"
  workspace_id   = "wrkspc_01..."
}
```